**Q: Does the renewal-tracker skill just list dates, or does it tell me what to do about them?**

It suggests next steps as well. The output of the renewal-tracker skill, from the commercial-legal plugin in Anthropic's claude-for-legal repository, includes recommended actions of two kinds. One is whom to ping, which is the business owner recorded in each entry of the renewal register (the `business_owner` field). The other is which contracts have uncapped renewal pricing, so that the team can get leverage before the notice window closes. The skill's sample register entry shows both pieces of data:

```yaml
  price_on_renewal: "then-current list (uncapped)"
  business_owner: "jane@company.com"
```